**Design note: Microsoft Foundry hosting and preserved thinking**

*Context.* Our chat service calls Claude through the Messages API on Microsoft Foundry and sends each assistant turn back with its thinking blocks. Preserved thinking, the feature that governs which of those earlier reasoning blocks the model can use, is listed separately for Foundry's two hostings. The service uses Claude Sonnet 5.6 today, and the team wants to try Claude Opus 5.6.

*Hosted on Azure.* Preserved thinking is available for four models: Claude Opus 5.5, Claude Sonnet 5.6, Claude Sonnet 5.5, and Claude Haiku 5.5. Our current model is included and Claude Opus 5.6 is not.

*Hosted on Anthropic.* The list has nine models: Claude Fable 5.2, Mythos 5.2, Fable 5.1, Mythos 5.1, Opus 5.6, Opus 5.5, Sonnet 5.6, Sonnet 5.5, and Haiku 5.5. Amazon Bedrock (bedrock-runtime) and Claude Models on Google Cloud (Google managed) share this same Messages API list.

*Implementation effort.* Enabling the feature takes no work. On a model that supports preserved thinking, it is always on in the Messages API, just as it is in Managed Agents.

*Decision.* The Claude Opus 5.6 trial runs on Foundry hosted on Anthropic.

*Portability.* Should the service later need one model choice that has the feature on every platform, Claude Sonnet 5.6 doesn't qualify, since Amazon Bedrock (the offering separate from bedrock-runtime) doesn't list it. The candidates would be Claude Opus 5.5, Claude Sonnet 5.5, and Claude Haiku 5.5, the only three models covered on the Claude API, Claude Platform on AWS, and both variants each of Bedrock, Google Cloud, and Foundry.